`slack_channel_id` is a read-only String beginning with `slch_` in the `anthropic_beta_claude_tag_slack_workspace` data source of the Anthropic Terraform provider. Under `sources.enabled.slack_channel` and `sources.environment_id.slack_channel` it is the channel's identifier. The same attribute name appears under `sources.enabled.slack_parent_channel`, where it keeps the `slch_` prefix and identifies the parent channel.

```text
sources.enabled.slack_channel.slack_channel_id
sources.environment_id.slack_channel.slack_channel_id
sources.enabled.slack_parent_channel.slack_channel_id
```